**Can I watch tokens arrive for each item in a Claude batch? Setting `stream` should do it, no?**

No. The Message Batches API has no streaming, because a batch request can't set `stream`. Batches are processed asynchronously, and you read each request's result once the batch has ended. While you're cleaning up the request parameters, remove three other things that batch requests don't allow: the `speed` parameter, the `fallbacks` parameter and the value `max_tokens: 0`. An ordinary value such as `max_tokens: 16000` is fine. If what you really want is a sign of progress, retrieve the batch with the TypeScript SDK's `client.messages.batches.retrieve(id)` and log `request_counts.processing`, which counts requests rather than tokens.